**I'm new to this. When I remove a person from a workspace with the Claude API, what do I have to tell it? Can I just give their name?**

The call identifies people and workspaces by ID. The Claude API's Delete Workspace Member endpoint, which ends a user's membership in a workspace, takes two path parameters, meaning values that you write directly into the URL. Both are strings:

- `workspace_id` is the ID of the Workspace, in a form like `wrkspc_01AbCdEfGhJkLmNpQrStUvWx`.
- `user_id` is the ID of the User, in a form like `user_01WxYzAbCdEfGhJkMnPqRsTu`.

The workspace ID comes first in the path and the user ID comes last:

```
DELETE /v1/organizations/workspaces/{workspace_id}/members/{user_id}
```